**Who does what under the On-Call Kit's ONCALL.md policy**

Anthropic's On-Call Kit (GitHub repository anthropics/oncall-kit) puts Claude in a team's incident channel. Its policy template, `templates/ONCALL.md`, divides authority between people and Claude as follows.

| Task | Humans and their tools | Claude |
|---|---|---|
| Severity levels, incident command, stakeholder communications | Stay with the team's existing incident-management process | Never runs an incident; never communicates to stakeholders beyond the on-call channel |
| Opening an incident | A human declares it | May propose that something deserves an incident, never declares one |
| Changing an incident's state | Left to people | Never changes a state; uses the lifecycle rules only to decide what to report |
| Detection | Deterministic alerts always page humans directly | Never in the detection path |
| Alert rules for a new service | A human installs them | Proposes conservative starter rules before launch |

The first row reflects the template's statement that the kit plugs into the existing process and does not replace it. For the second, the declaration method must match the `incidents` binding in `STACK.md`, the generated file that maps each capability to the tool the channel has connected.

Claude still has a part in paging. The team's paging criteria supply the values for the deterministic rules it proposes, both starter rules and tuning proposals after incidents. They also define page-severity for what Claude finds during triage, and each page or no-page decision is logged per rule 3a of the kit's `CLAUDE.md`.

Starter rules are drawn by analogy to the closest existing service, and a monitoring routine is never the substitute. The template's reason: "Coarse rules that cannot die silently beat clever monitoring that can."